# Code review: a monthly cost export grouped by Claude project tag

The script under review pulls a month of spend from the Analytics API cost report (beta) for a Claude Enterprise organization, grouped by the project tag `cost_code`, a label that assigns each project an internal code. It sends one request and sums the rows:

```
GET /v1/organizations/analytics/cost?starting_at=...&ending_at=...&time_bucket_width=1d&group_by[]=tags.claude_project[cost_code]&limit=1000
anthropic-beta: analytics-usage-cost-2026-08-24
```

**Correct as written.** The beta header is right. The daily bucket width suits the job, because daily buckets span up to 31 days in one call and therefore cover a whole month.

**Must fix: paging.** A call returns 1000 rows at most, and the script ignores `has_more`. It has to keep paging for as long as `has_more` is true, otherwise the totals will be too low.

**Must fix: units.** The output column is labeled as dollars and each amount is cast to an integer. The API reports cents, and amounts can include fractions of a cent, which the cast discards.

**Must fix: discount.** The script applies the organization's discount to the sum. The amounts already include it.

**Should fix: invoice check.** The job fails whenever its total differs from the invoice, yet these amounts may not match it. The Spend by project report for the same tags shows amounts before credits, leaves out usage covered by seats, and can change recent figures until about a week after month end.

**Deployment notes.** The Analytics API must be turned on, and the key needs the `read:analytics` scope. Tag filter text is part of the URL and may show up in request logs. Paths and names may change during the beta.